Claude Opus 5.6, Claude Opus 4.6, Claude Sonnet 5.6, Claude Sonnet 4.6 and Claude Fable 5.2 share the same pattern for threshold compaction, the Messages API beta that summarizes older context automatically. All five are supported on the Claude API, Amazon Bedrock (bedrock-runtime), Claude Platform on AWS, and Claude Models on Google Cloud (Anthropic managed). None of them is listed for it on Amazon Bedrock, the listing that is separate from bedrock-runtime.